Covering 90% of daily decoding needs, meaning the routine work of resolving nicknames, acronyms and codenames, is the goal set for one small file. To aim at that figure, the file stores the user's preferences, between 5 and 15 active projects, about 30 of the most common acronyms and terms, and roughly 30 people the user deals with most. The file is `CLAUDE.md`, called the hot cache in the memory-management skill of the productivity plugin in Anthropic's anthropics/knowledge-work-plugins repository.